Every request from a tabletop game's character-name generator began failing with a 400 error on the day its developer moved to API version `2026-10-21`. The prompt hadn't changed. The request still included `top_k`, copied long ago from a tutorial on getting more variety.

That parameter is the cause. Starting with API version `2026-10-21`, the Messages API returns a 400 error on every model when a request sends `temperature`, `top_p` or `top_k`. Going back to an earlier version isn't a dependable fix, because there Claude 4.7 and later models and Claude Mythos Preview can also return a 400 error for them. The remedy is to omit all three and guide Claude through the prompt, as in this Python request:

```python
message = anthropic.Anthropic().messages.create(
    model="claude-opus-5-6",
    max_tokens=1024,
    messages=[{"role": "user", "content": "Invent ten dwarf names. Make each sound very different from the others."}],
)
```